The supported model list for Claude Platform's web fetch tool, which retrieves webpages and PDFs, has 20 entries. Grouped by family, the IDs are:

* Fable: `claude-fable-5-2`, `claude-fable-5-1`, `claude-fable-5`
* Mythos: `claude-mythos-5-2`, `claude-mythos-5-1`, `claude-mythos-5`, `claude-mythos-preview`
* Opus: `claude-opus-5-6`, `claude-opus-5-5`, `claude-opus-5`, `claude-opus-4-8`, `claude-opus-4-7`, `claude-opus-4-6`, `claude-opus-4-5-20251101`
* Sonnet: `claude-sonnet-5-6`, `claude-sonnet-5-5`, `claude-sonnet-5`, `claude-sonnet-4-6`
* Haiku: `claude-haiku-5-5`, `claude-haiku-4-5-20251001`

With `claude-mythos-preview`, the tool is available on the Claude API and Microsoft Foundry.